**What a new Claude Code session decides for you**

Four choices are already made when a Claude Code session opens: the permission mode (auto mode, for interactive terminal and VS Code sessions), the model and effort (Claude Opus at medium effort, on most plans and providers), whether work gets delegated to subagents, and compaction of the conversation as it lengthens. Most of the time none of them needs attention. The moment to change one comes when a task eats more tokens, time, or interruptions than it was worth. To find out where the cost went at that point, run `/usage` in the session.